A Claude Code plugin manifest can contain an unrecognized field or lack some metadata and still be accepted at runtime, with validation reporting only a warning. If you want those warnings to stop a commit or a CI job, raise them to errors by adding `--strict` to `claude plugin validate`. A warning then makes the command exit `1` with the verdict line `Validation failed (--strict treats warnings as errors)`.

```bash
claude plugin validate ./my-plugin --strict
```